**Spreading a large task across many agents in Claude Code**

When a task was large or complex, Claude Code 2.1.154 (May 28, 2026) offered a way to have tens to hundreds of agents work on it in the background, with Claude orchestrating them. Starting it took a request to Claude to create a workflow, and the resulting runs could be viewed with `/workflows`. The feature is called dynamic workflows.